An engineer at a logistics company edits the configuration file so that Claude can reach a new shipment-tracking server inside the company network. She saves the file and tests, and nothing behaves differently. Her team deploys through Argo CD, and the instructions she finds mostly mention Helm and Docker Compose.

She is running the MCP tunnel stack in Claude Enterprise, the components that connect Claude to MCP servers on a private network. Editing a setting on a running install of this stack is only the first half of the job. After the edit, she must apply the change for it to take effect.

Her deployment tool needs no separate set of settings. Installs deployed with Argo CD or `kubectl apply` follow the Helm configuration instructions, unless an instruction names that tool specifically. For her Argo CD install, she makes the edit the Helm way and then applies the change.